"Summarize the files in this folder" goes out from an application, Claude runs whatever tools it needs on its own, and results stream back over server-sent events (SSE). This is how an exchange works in Claude Managed Agents (beta). The user's turn, the tool results and the status updates along the way share a single name as messages between application and agent: they are all events.